A small bookkeeping firm learns that the software its whole workflow depends on is going away, just as client numbers have dropped. The partners ask whether a tiny team could realistically rebuild the system on its own.

Lina Ochman of Anthropic described one team that did, in her September 10, 2026 article on the Claude SMB Tour. A five-person trucking compliance shop in Tennessee lost 60% of its clients in a market downturn and then received 30 days' notice from its core software vendor. The team rebuilt the system themselves with Claude. According to Ochman, their fuel tax filing error rate went from 7% to zero, and they became set up to handle twice their old peak volume with the same five people. She used the case to argue that AI acts like an equalizer when resources are tight.